A university's IT group gives student projects access to the Claude API through a shared relay that normalizes requests. One student's astronomy tutor keeps losing Claude's earlier reasoning, and nothing in her own code explains why.

The cause is preserved thinking. When a `thinking` block is sent back, the Claude API checks that the conversation before it is unchanged. Whatever a library, proxy or gateway rewrites while forwarding counts as an edit to that history, and the student can neither see nor fix it.

The relay should forward her `anthropic-beta` values and her `thinking.block_binding` object exactly as sent, and return the response's `input_transformations` field to her. That field reports dropped thinking blocks. It appears only when the `thinking-binding-controls-2026-08-01` beta reaches the API, so a relay that filters beta values leaves her drops silent.